**Why is our Owner talking about rotating Beta tokens when the thing we committed to a repo was a Tunnels API key?**

The Owner is following the leak response for research preview MCP tunnels in Claude Enterprise. When a Tunnels API key could be exposed, each tunnel's **Beta token** is treated as exposed as well.

An Owner first revokes each active key on the **Tunnels** page with **Manage keys** under **Tunnels API**. After that, the Owner rotates each Beta token, since it has no **Revoke**, and contacts your Anthropic account team. Warn the engineers who run the tunnel stack, because each rotation disconnects the tunnel clients that use that token. A tunnel marked "This is a beta tunnel" follows the beta tunnel steps, which archive it permanently. A check of each tunnel finishes the response.